An IT lead at a logistics company keeps a spreadsheet of the Claude add-ons that staff use. She fills it in by asking around, and she suspects it misses the ones that dispatchers built for themselves.

If the company is a Claude Enterprise organization, the Plugins API can replace the spreadsheet. `GET /v1/organizations/plugins` returns the plugins in the organization's marketplaces together with those in members' personal marketplaces, so the dispatchers' own plugins show up in the same inventory as the official ones. A marketplace is the container that holds plugins. Results are sorted by `created_at` descending, which puts the most recently created plugin first.

The call needs an Enterprise Admin API key with the `read:plugins` scope. Claude Platform (Claude Console) organizations and organizations with HIPAA readiness enabled cannot use this API.